**Two GitHub tokens for one user, both named `GITHUB_TOKEN`: can they share a vault?**

*I want one token for work repos and one for personal repos in the same Claude Managed Agents vault.*

Not under the same name while both are active. In Claude Managed Agents (beta), a vault is the collection of credentials tied to an end user, and every active credential in it needs a key that no other active credential in that vault uses. For environment variable credentials the key is `secret_name`, the variable's name. For MCP credentials it is `mcp_server_url`. Creating a second active `GITHUB_TOKEN` in that vault returns a 409, so give the second token a different `secret_name`. Keep the size cap in mind too: a vault holds a maximum of 20 credentials.